**My MCP tool bails out early so the Claude app doesn't time it out. What should it return?**

Return a result that tells Claude what work is left. For a tool named `install_on_tablets`, which installs a new software version on 12 tablets, the result could read:

```plaintext
Three of 12 tablets have the new version. Call this tool again to continue.
```

That text says how far the job got and asks for another call. It's one part of staying within the Claude app's limit of four minutes in total for a tool call to a remote MCP server on the web and desktop. The tool also has to stop before those four minutes are up and skip finished work the next time Claude calls it.